**Summarizing a tool runner conversation once the turn ends**

A tool run in the Anthropic TypeScript SDK can have its conversation compacted between turns, after the turn in progress is complete. The default config is `{ type: 'summarize' }`, and you can instead supply any config valid for the `compaction` param of `messages.create()`. The beta tool runner does not take `compaction` among its own creation parameters. You request it on the runner through `BetaToolRunner.compactBeforeNextTurn()`.

```ts
runner.compactBeforeNextTurn({ type: 'summarize' }); // same as the default
```